**I'm writing a wrapper script around Anthropic's `ant` CLI. My plan is to run `ant auth status` first and bail out if it exits non-zero, as a check that Claude API auth is healthy. Any problem with that?**

Yes: drop that check. `ant auth status` is purely a status report, and its exit code isn't something to script against as a health check.

What the command does well is answer a diagnostic question. Because `ant` can draw credentials from several places, such as `ANTHROPIC_API_KEY`, a stored OAuth profile or cloud platform settings, you sometimes need to know which one took precedence. The output tells you the credential source and the profile that won:

```sh
ant auth status
```

Read it when you're debugging a surprising identity, and keep your script's control flow independent of its exit code.